A solo founder choosing a language for a performance-sensitive tool reads that a well-known project was rewritten after launching in a different one. She wants to understand why its creator made the first choice and what had changed since.

Anthropic's July 16, 2026 code migration article tells the story of Bun. Co-founder Jarred Sumner originally chose Zig because it offered C-level performance with radical simplicity. That fit his circumstances as a solo founder "writing Bun in 1 year in a cramped Oakland apartment pre-LLM." The simplicity carried known tradeoffs. By 2026 the project looked very different: Bun's CLI was getting over 10 million monthly downloads and was used extensively within Claude Code. Sumner then used Claude Code to port Bun from Zig to Rust.